# Checklist: reviewing and withdrawing access to shared Claude chats

Claude offers controls at several levels for taking back access to chats that were shared by email invitation.

**For anyone who has shared a chat**

- **See what is shared.** Go to Settings > Privacy and look under Shared chats. Each entry gives the chat, the date and who has access, and you can turn off sharing for individual chats there.
- **Drop one person.** Click "Share" on the chat, find the person under People with access and remove them.
- **End sharing for a chat.** Click "Turn off" in the share dialog. The link stops working immediately for all recipients.
- **Delete the chat.** The shared snapshot is removed with it, and the link stops working.

**For admins on Team and Enterprise plans**

These controls are in the Sharing section of Organization settings > Data and privacy.

- **Cut off outsiders.** Turn off Share chats externally. This setting, off by default, is what lets members invite people outside the organization by email to a view-only snapshot, which they open by signing in with the invited address. Once it is switched off those people lose access, and switching it on again won't bring their access back.
- **Disable sharing for the organization.** Turn off Share chats. The settings Share chats with everyone in your organization and Share chats externally apply only while Share chats is on. Disabling it also disables Share chats externally, and outsiders don't regain access.
- **Review activity (Enterprise plans).** Export audit logs, which include sharing activity.